A cloud administrator supports several teams that reach Claude through different providers. A data team asks whether one script that submits hundreds of requests together at a discount will run everywhere the company uses Claude.

The script uses the Message Batches API, which sends many requests in one call for replies that can take up to 24 hours. It won't run on every platform. The Message Batches API works on:

- the Claude API
- Claude Platform on AWS
- Claude Models on Google Cloud (Anthropic managed)

It isn't available on Amazon Bedrock, Microsoft Foundry, or Claude Models on Google Cloud (Google managed). The two Google Cloud offerings differ, as do the two on Amazon's side, so the administrator has to check exactly which one each team uses. Amazon Bedrock and Google Cloud each have their own way to send requests as a batch.